An assistant corporate secretary has three updates on her desk: the board has reorganized its committees, the schedule for reviewing quarterly filings has moved, and the company has a new registered agent. She needs to know where each one belongs in her saved profile.

The `/corporate-legal:customize` skill, from the corporate-legal plugin in Anthropic's claude-for-legal repository, sorts these by module. Committee structure sits in the Board & Secretary module, alongside house consent format and signatory preferences. The filing review schedule belongs to the Public Company module, which covers the reporting calendar, disclosure controls and 10-K/10-Q review timing. The registered agent is in the Entity Management module, together with the entity table, filing jurisdictions and annual report calendar. She can name a module or describe the update in her own words.